Anthropic's approval of a customer's own Enterprise Frontier Safeguards (EFS) application isn't ended when a platform on Claude Platform removes its eligibility mark from that customer's user profile. As a result, `programs.efs` on the profile (`Programs.Efs` in C# and Go) can hold on to its value, or regain it, instead of settling at `null`. For this kind of customer, moving their traffic off EFS is the action that ends EFS through the platform.